# Handover letter: the Bedrock clients in our PHP, Ruby, C# and Go services

You're inheriting four services that call Claude Opus 4.6 through Amazon Bedrock's `bedrock-runtime` endpoint with Anthropic's SDKs. Each builds its client differently.

The PHP storefront supplies AWS credentials explicitly. Its class is `Anthropic\Bedrock\Client`, and the session token goes in an argument called `securityToken`.

```php
use Anthropic\Bedrock;

$client = Bedrock\Client::withCredentials(
    accessKeyId: getenv('AWS_ACCESS_KEY_ID'),
    secretAccessKey: getenv('AWS_SECRET_ACCESS_KEY'),
    region: 'us-west-2',
    securityToken: getenv('AWS_SESSION_TOKEN'),
);
```

It sends requests with `$client->messages->create(maxTokens: ..., messages: [...], model: ...)`.

The Ruby worker constructs `Anthropic::BedrockClient` with no arguments, and its token limit is spelled `max_tokens` rather than PHP's `maxTokens`.

```ruby
require "anthropic"

message = Anthropic::BedrockClient.new.messages.create(
  model: "global.anthropic.claude-opus-4-6-v1",
  max_tokens: 256,
  messages: [{role: "user", content: "Hello, world"}]
)
puts message.content.first.text
```

The other two services authenticate with a bearer token, which Bedrock accepts instead of AWS credentials. Both bundle the token with the region. In C#, an `AnthropicBedrockApiTokenCredentials` object with `BearerToken = "your-bearer-token"` and `Region = "us-west-2"` is passed to `new AnthropicBedrockClient(...)`. In Go, `cfg` is an `aws.Config` whose `Region` is `"us-west-2"` and whose `BearerAuthTokenProvider` is `bedrock.NewStaticBearerTokenProvider("your-bearer-token")`, and the client comes from `anthropic.NewClient(bedrock.WithConfig(cfg))`.

Please leave the SDK version pins in place. The latest SDK sends API version `2026-10-21` by default, and requests that send it to models numbered 4.6 or lower on Bedrock can return a 400 error.